**Q: AnythingMCP: which shop platforms and parcel carriers?**

For e-commerce and marketplaces, AnythingMCP's ready-made connectors include Etsy, WooCommerce, Magento, Amazon Seller Central, eBay, Kaufland, Vinted and Mercado Libre. For shipping, they include DHL, DPD, GLS, Sendcloud and Shipcloud. AnythingMCP is a plugin in the Claude marketplace that turns such business APIs into tools Claude can use, and these names are a selection from the 180+ connectors that its listing advertises. One of the listing's sample questions for Claude comes from this area: "Which Etsy listings sold last week?"